Several teams at a fitness coaching company share one self-hosted Claude Managed Agents server, including a weekly scheduled job that drafts training plans. The platform owner intends to forbid agent-written multi-agent scripts without breaking anyone's agents.

The scripts belong to dynamic workflows (beta). While the feature is off, the server will not start a session with an agent that still has workflows, so the agents have to change before the server does:

1. List the agents and pick out those with multiagent type `multiagent_20261001`.
2. Have each owner turn workflows off in that agent's workflow settings.
3. Where a scheduled deployment or a client uses an earlier version of one of these agents, ask its creator to switch to the new version. The weekly job needs this check.

Only then does the owner add `enabled: false` under `workflows:` in the settings file and apply the change.